The size limit for moving a project from standalone Claude Design (claude.ai/design) to Claude is about 4000 files or 1 GB, and a project above either figure is too large to move. The fix is to download a copy, remove the files you don't need, and start the move again. A separate blocker is a limit on artifacts in Claude, which is where moved projects end up. Deleting unneeded artifacts may make room, but everything in a deleted artifact is lost.